Funnel is a plugin in the Claude marketplace on claude.com, listed at claude.com/marketplace/plugins/funnel. Its listing summarizes it in one line: "Cross-channel marketing analytics across 600+ connectors". Cross-channel here means that the analysis spans several marketing platforms, such as Google Ads, TikTok Ads and HubSpot. The listing carries an "Add to Claude" link and names the tools that the plugin supplies.